**Why a Managed Agents session stopped working**

An agent in Claude Managed Agents can go quiet because it needs the next `user.message`, because a pending tool call needs a `user.custom_tool_result` or a `user.tool_confirmation`, or because the session hit its budget cap. All of these cases produce one event type, `session.status_idle`. Since the type alone does not separate a finished task from a blocked tool call or a budget pause, a client inspects the `stop_reason` on the event before choosing what to send.